# Worked example: a healthy Google Cloud worker that the stats don't count

Priya runs Claude Managed Agents (beta) through Claude Models on Google Cloud (Anthropic managed) and wants tool calls executed on her own machines. That takes an environment worker, the process that serves a `self_hosted` environment's work queue. On this platform she writes the worker herself rather than running a prebuilt one.

**Her build.** The worker calls the Environments Work endpoints directly, authenticates with Google Cloud credentials, and receives the environment ID. She generates no environment key, and she neither installs nor starts the `ant` worker on the host. Her laptop still needs the `ant` CLI or the SDK for the stats and session steps.

**Her permissions.** She grants the worker's Google Cloud identity `roles/claude.user` on the project, a role that holds every permission a worker needs. She also keeps those credentials where the agent's tool calls can't reach them.

**The surprise.** The worker is polling, but the queue statistic `workers_polling` reads 0. That connection check counts only workers that send the `Anthropic-Worker-ID` header, and hers sends none. She assigns the worker an ID that no other worker uses and sends that same value in the header on every poll for work. The count then includes her worker.

**The restart.** While she has the worker stopped to deploy the change, a colleague creates a session. It doesn't fail for lack of a connected worker; it stays queued until the worker returns and claims it.

**The final check.** She asks the agent to write the output of `uname -a` to `hello.txt` in its working directory. She looks for the file in her own worker's working directory and finds her host's kernel described there, which shows the tool calls ran on that host.